# Post-incident review: the day tool call frames started arriving

*A fictional review from a team that runs an AI security server for Inference hooks, the Claude Enterprise feature in which Anthropic asks an organization's own HTTPS server for an allow or deny verdict.*

**What happened.** For weeks the server saw only bodies with `"type": "prompt"`, and its Python code raised an exception on anything else. An administrator then turned on **Validate tool calls**, and bodies with `"type": "tool_call"` began to arrive.

**Why it mattered.** Every frame holds something up. A prompt frame arrives before inference starts, a tool call frame before any tool call in the model's response runs, and a file frame before the file is stored. Anthropic waits until the server responds or the verdict timeout elapses.

**Root cause.** The team treated the traffic it had seen as the whole protocol. Tool call frames depend on **Validate tool calls**, and file frames depend on **Check files**, so the mix an organization receives follows its settings. A server cannot count on getting every kind.

**Fix.** Routing now covers all three events and has a fallback:

```python
HANDLERS = {
    "prompt": review_prompt,        # governed inference request
    "tool_call": review_tool_call,  # response containing tool calls
    "file": review_file,            # file covered by a file check
}

def route(frame):
    handler = HANDLERS.get(frame.get("type"), review_unknown)
    return handler(frame)
```

The four `review_*` functions are the team's own. `review_unknown` exists because an unrecognized `type` should be handled gracefully for forward compatibility.

**Related finding.** A validator also rejected any `metadata` other than `{}`. That object is a reserved map of string keys to string values, empty today. The check was removed so that a missing `metadata`, a present one, or one with unfamiliar keys all pass.